To get hand-written MCP (Model Context Protocol) server entries working in Claude Code, save the file and begin a new session in that project. Approve the servers if a prompt asks you to, and then run `/mcp` to see whether they are listed as connected. The new session is needed because startup is the point at which Claude Code reads the project's `.mcp.json`.